Cost, impressions and clicks for a Google Ads campaign, ad group or keyword fall to the `google-ads` skill. Spend and similar metrics for a Microsoft Advertising (Bing Ads) campaign, ad group, keyword or ad fall to `microsoft-ads`. For Facebook and Instagram ad placements, which are Meta Ads, campaign, ad set or ad metrics belong to `facebook-ads`. All three skills manage their platform as well as analyze it, and all three come with the Claude plugin Windsor.ai for Shopping Feeds.